**A conversation about a capacity-planning script**

Priya had been asked to write a script that tracks spending and limits for her company's Claude Console organization. She brought her questions to Marek, who administers it.

**Priya:** Which APIs give me the numbers?

**Marek:** A Console Admin API key, the credential that manages and reports on our organization, opens three reporting APIs. The Usage and Cost Analytics API reports token usage and cost. The Usage and Cost API covers usage and cost too, but it's the legacy one. The Claude Code Analytics API reports on Claude Code productivity.

**Priya:** And limits?

**Marek:** The same key calls the Rate Limits API. You can read the organization's rate limits there, and you can set workspace limits. The key can also read our IP allowlist, though those endpoints are in beta.

**Priya:** I only need to read. Can you issue a key restricted to reports?

**Marek:** No. Console Admin API keys come with no scopes to choose, so whatever program holds one can manage the entire organization where the key was created. Scoped keys exist for Claude Enterprise organizations on `claude.ai`: an Enterprise Admin API key reaches only what its scopes allow.

**Priya:** I also want Claude to write a summary paragraph of the figures. Can this key send that request?

**Marek:** It can't, because an Admin API key can't call Claude. A token whose only scope is `org:admin` can't either. Messages, Files, and Managed Agents take a Developer API key. Look on the Console's **API keys** page, where it's simply called an "API key". Your script will hold two keys, one for each job.